The Slop Test, the outreach-composer skill's review file in Anthropic's small-business plugin, has a table of banned filler with a reason for each entry. "Reach out," "circle back" and "touch base" belong to a corporate register that almost no owner uses. "Leverage," "utilize" and "solutions" are words nobody says out loud. "Synergy," "align" and "unlock" are instantly recognizable as generated. "Excited to" is cut because manufactured enthusiasm reads as fake.